A coworking space's booking assistant, written with the Python SDK on `claude-opus-5-6`, lets Claude look up its own tools. Some follow-up requests are rejected. The cause is a helper that sends back a result for anything carrying an ID.

With the tool search tool on the Claude API, a response can hold two kinds of call. The `server_tool_use` block, with an ID such as `srvtoolu_01ABC123`, is the catalog search. Anthropic's servers have already run it, so the app never returns a `tool_result` for it, and the API rejects a request that does.

The `tool_use` block, with an ID such as `toolu_01XYZ789`, is Claude calling a tool that the search discovered, for example a room booking tool. The app runs that tool and replies with a `tool_result`, exactly as in standard tool use. The helper should act on `tool_use` blocks only.